A 529 `overloaded_error` is one of the errors that a request with a JSON output schema can receive before Claude runs. In Claude structured outputs, the API compiles such a schema ahead of running the model, and this error can be returned while the API is busy compiling schemas. The right response is to retry later.